`extra_body={"temperature": 0.2}` keeps a sampling setting alive in the `anthropic` Python SDK 1.x, where `temperature`, `top_p` and `top_k` are no longer keyword arguments. The dict is merged into the request JSON as-is. Three conditions must all hold: the code sends Claude API version `2023-06-01`, the pinned model accepts the parameter, and the code visibly depends on it, for instance through an A/B test on temperature or a documented determinism requirement. Otherwise the setting is deleted.

```python
client.messages.create(..., model="claude-sonnet-4-6", extra_body={"temperature": 0.2})
```